Someone on Kwame's team pasted the secret for their callback address into a group chat. His first plan is to delete the address from the Anthropic organization and register it again from his Rust admin tool, just to get a fresh secret.

A dedicated method does this job. In the Anthropic Rust SDK, an organization webhook endpoint's signing secret is regenerated through the beta webhooks resource:

```rust
client.beta().organization().webhooks()
```

Kwame calls `regenerate_signing_secret(WebhookRegenerateSigningSecretParams)` on it. The method sends `POST /v1/organizations/webhooks/{webhook_endpoint_id}/regenerate_signing_secret`, so it acts on the existing endpoint named by `{webhook_endpoint_id}`. Awaiting the call returns `BetaOrganizationWebhookEndpointSigningSecret`. That type differs from `BetaOrganizationWebhookEndpoint`, which `retrieve` and `update` return, so his tool needs separate handling for the result.